**Adding an example and flagging uncertainty in Claude Cowork**

Two practices improve the drafts Claude produces in Claude Cowork, for instance while building an "Ask the Company" agent. Adding an example to match means dropping an example you like into the working folder, the folder of files Claude has access to, so that Claude matches its structure and voice. Asking it to flag uncertainty means adding this to the prompt, which shows you where to look first during review:

```
flag anything you're not confident about
```